**How fast does the tool runner's message history grow per turn? One message?**

Two, in the measured example. The Claude Cookbook tutorial on automatic context compaction (November 24, 2025) logged the history length on every turn of a baseline run: `claude-sonnet-4-6` processing 5 support tickets through the Anthropic Python SDK's beta `client.beta.messages.tool_runner`. Compaction, which clears the history and resumes from a summary, was not enabled. The count started at 1 message on turn 1, the single user prompt. It then went to 3, 5, 7 and onward, reaching 19 on turn 10, 39 on turn 20 and 73 on turn 37. It never dropped during the run.